About 25 words is the most that each version gets when a lesson document offers several versions of the same thing, such as supports for each group, differentiation for each phase or look-fors by tier. The versions are set next to one another for comparison and never run as consecutive paragraphs of several sentences. This handling of parallel variants is required by the output contract of the `k12-lesson-plan-creation` skill in the GitHub repository anthropics/k12-teacher-skills.